**Q: I set up SSO for Claude for Government and planned to have everyone launch it from the tile in Microsoft My Apps, like our other tools. Is that okay?**

That route is not supported. Claude for Government does not support starting sign-in from the application's tile in an identity provider's app portal, Microsoft My Apps included. Running a sign-in test from the provider's admin console is unsupported too.

Direct people to one of two starting points. They can begin in a Claude app, for example by choosing **Sign in with your organization** in Claude Desktop, or they can open the web portal in a browser. From either place, Claude for Government sends them on to your identity provider.